Enabling Claude Code's PR Steward for the same GitHub repository in several Claude organizations keeps it from starting on a pull request. The remedy lies with the Owners or Claude Ship admins, who take the repository out of every organization except the one that keeps it. You can recognize this conflict by the comment `this repository has PR Steward enabled in more than one Claude workspace`.